# Which User Event Fits? A Guide for Managed Agents on Amazon Bedrock

Managed Agents sessions on Amazon Bedrock define eight user and system event types, all accepted as filter values by the beta List Events endpoint: `user.message`, `user.interrupt`, `user.tool_confirmation`, `user.custom_tool_result`, `user.define_outcome`, `user.tool_result`, `user.mcp_elicitation_response` and `system.message`. Two cautions apply. Sending `user.define_outcome` fails with a 400 error on Bedrock, and filtering on `user.mcp_elicitation_response` fails with a 400 error if the service does not support MCP elicitation.

**To say something in the conversation,** the type is `user.message`. Its `content` array holds text, image, document or redacted blocks. The listed event has an `id` that begins with `sevt_` and a `sent_by` field naming the caller, which is null if no sender was recorded.

**To stop the agent and take back control,** the type is `user.interrupt`. Its reach depends on `session_thread_id`:

| Session | `session_thread_id` | What is interrupted |
|---|---|---|
| Any | present | only the named thread |
| Multiagent | absent | every non-archived thread |
| Single-agent | absent | the primary thread alone |

**To permit or refuse one pending tool call,** the type is `user.tool_confirmation`. It applies when an `agent.tool_use`, `agent.mcp_tool_use` or `agent.custom_tool_use` event shows `ask` as its `evaluated_permission`. That event's id becomes `tool_use_id`, and `result` is set to `allow` or `deny`. A refusal may include a `deny_message` explaining the decision.

An interrupt acts on whole threads, while a confirmation answers a single tool use event.